**Q: What does a working curl request for a remote session's transcript look like on the Claude Compliance API? I'm unsure where my key goes.**

Send the Compliance API key as a Bearer token in the `Authorization` header, put the remote session's ID in the path, and include the `anthropic-version` header:

```bash
curl https://api.anthropic.com/v1/compliance/apps/sessions/remote/$CLAUDE_REMOTE_SESSION_ID/messages \
    -H 'anthropic-version: 2026-10-21' \
    -H "Authorization: Bearer $ANTHROPIC_COMPLIANCE_API_KEY"
```

Set `CLAUDE_REMOTE_SESSION_ID` and `ANTHROPIC_COMPLIANCE_API_KEY` in your shell first. This GET request returns the transcript entries in `data`, oldest first by default. A malformed session identifier returns 400. You get 404 for a session that is still `pending`, deleted, or outside the organizations the key may read.